Technical capabilities and Anthropic's approach to model development and security were the reasons one financial services company selected Claude, according to an Anthropic customer case study. The decision came after an exploration of various AI models that started in 2023. The company was Brex, whose platform combines global corporate cards, spend management, banking and travel.